An architecture firm's internal tools developer stores drawing-review procedures in a private GitHub repository. He wants an agent to follow them and wonders whether instruction files need their own special credential.

They don't. Claude Managed Agents (beta) loads such procedures as repository skills, folders at `.claude/skills/<skill-name>/SKILL.md` in a repository mounted on a cloud sandbox session. For a private repository, the `github_repository` resource's `authorization_token` must have access to that repository. It is the same personal access token flow used for any repository mount.

In Python, the entry in the session's `resources` list looks like this:

```python
{
    "type": "github_repository",
    "url": "https://github.com/org/repo",
    "authorization_token": "ghp_your_github_token",
}
```

The field is `authorizationToken` in the Java and PHP SDKs and `AuthorizationToken` in C# and Go. He replaces the placeholder with a token that can reach the firm's repository.